The reg-gap-analysis skill in the privacy-legal plugin of Anthropic's claude-for-legal repository saves its result as a dated markdown document. The remediation plan table inside it becomes a tracker, with status updated as items close. Even when the analysis concludes "no gaps, we're compliant," the skill says to write the document anyway, because it is useful evidence later that the team looked.